The analysis delegate is an optional part of the merchant agent in Claude for commerce, the open-source blueprint for commerce agents on Claude. It runs read-only queries under a time and size budget, supporting the agent's explanations of business performance: why a metric moved, which segment drove the move, and how the store is pacing against a comparable period. In the retail example, the delegate works over a SQL view.